# Pull request: stop assuming that key events alternate

**Scope:** our Python receiver for organization webhooks (beta, Claude API). It handles events about customer-managed encryption keys (CMEK), which the Admin API calls external keys.

**Bug.** The old code treated `external_key.failed` and `external_key.recovered` as a strict toggle:

```python
data = event["data"]
if data["type"] == "external_key.recovered" and data["id"] not in failed_keys:
    raise ValueError("recovery without failure")
```

Either event can go missing, so a recovery with no earlier failure is legitimate, and so are two failures back to back. The gaps have several causes:

- Anthropic notices a refusal from our key management service (KMS) only when a request uses the key, so an unused key might never produce `external_key.failed`.
- If nothing uses the key within about a day of the last refusal, Anthropic stops waiting for a success, and `external_key.recovered` might not be sent.
- A KMS outage or timeout isn't a refusal, so both events might be absent.
- When keys at several organizations start failing at about the same time, both events and the notification emails might be missed, because Anthropic or a cloud provider might be the cause.

**Change.** Both events now produce the same follow-up request, whatever came before:

```python
def validation_path(event):
    key_id = event["data"]["id"]  # starts with ekey_
    return f"/v1/organizations/external_keys/{key_id}/validate"
```

A worker sends `POST` to that path after the handler has returned `2xx`. It authenticates with an Admin API key; an `org:admin` token also works.

**Also fixed.** The column `failed_at` is renamed `first_send_attempt_at`. An event's `created_at` records when Anthropic first tried to send it, not when the key failed or recovered. The parser now accepts fractional seconds, as in `2026-11-20T09:14:07.482913Z`.

**Reviewer note.** After someone fixes a key, we rerun validation and the per-workspace checks and don't wait for the recovery event.